Two conditions come with the number 128 when it describes concurrent workflow agents in self-hosted Claude Managed Agents. First, it is counted per server, not per workflow run or per session. Second, it assumes that nobody has changed `scheduler.max_concurrent_turns` from its default. Workflow agents belong to dynamic workflows, the beta feature where an agent-written script starts many agents. Separate settings limit how many work at once in narrower scopes: `workflows.max_live_threads_per_run` for each new run and `workflows.max_live_threads` for all of a session's runs.